**We have a spend commitment with Anthropic. I've heard we can put some of it toward partner tools, even from a vendor we already use. Is that correct?**

Yes, provided your company is an eligible enterprise customer. Anthropic's November 4, 2026 announcement says that eligible enterprise customers can apply a portion of their committed Anthropic spend toward the partner solutions on Claude Marketplace, where teams find partner tools and services for Claude. One commitment then works across Claude and partner products, whether the customer is buying something new or expanding with a platform it already uses. Two limits apply: the customer must be eligible, and it is a portion of the committed spend that can be applied.